**Q: I'm good at prompting Claude in the browser. Isn't putting Claude in my app just the same prompts sent from code?**

No, building on the Claude Platform is a different skill from prompting. A chat in a browser tab answers a question, and the thread ends there. An application does more: it sends Claude structured requests, hands it tools, lets it act on real systems, and runs that loop for one user or a million. The Claude Platform exists to close the gap between those two situations. To get value from it, you need to understand what a request contains, how an agent decides what to do, and where the costs and limits are.